Some applications change models partway through a conversation, and their post-fix eval may still list dropped `thinking` blocks. On Claude API models with preserved thinking, such as Claude Fable 5.1, a check apart from the history comparison determines whether the current model can read a block at all. Entries from it are counted by themselves in a `drop_block` run and are not added to the history-edit total. They are called model-check entries, and they fall outside the Arm 3 goal of no `prefix_binding_mismatch` entries in the three-arm protocol.